**Q: My understanding is that Linux is the usual place to run a Zoom meeting bot. Is that still the advice, or is Windows just as common?**

Your understanding matches the Zoom plugin's meeting-bots guide. Its platform table marks Linux as recommended, with the reason given as "headless, server-side", which fits a bot that the guide defines as a headless application. Windows and macOS are both listed as "Possible but not typical". Neither is ruled out, but the guide's architecture and its join-and-record pattern are built around a Linux bot using the meeting-sdk/linux skill.